`cache_control: { type: "ephemeral" }` on a top-level `system` block and a trailing `role: "system"` message can share one request in the Claude API TypeScript SDK. The first marks the stable system prompt for caching. The second adds a late operator instruction without editing that cached text. The model in `MODEL_ID` must support mid-conversation system messages. The call is the ordinary `client.messages.create`, with no beta header.

```typescript
const response = await client.messages.create({
  model: MODEL_ID,
  max_tokens: 16000,
  system: [
    { type: "text", text: STABLE_SYSTEM, cache_control: { type: "ephemeral" } },
  ],
  messages: [
    ...history,
    { role: "user", content: userMessage },
    { role: "system", content: "Terse mode enabled - keep responses under 40 words." },
  ],
});
```